# Long-running sessions in Claude Code: what changed in August 2026

A Claude Code session left alone can stop making progress for several reasons. Versions 2.1.233 (August 14, 2026) and 2.1.234 (August 17, 2026) addressed four of them.

**A usage limit is reached.** With 2.1.234, Claude Code began continuing the session automatically once a claude.ai usage limit resets. Anyone who prefers to resume by hand turns off "Continue automatically at usage limit" in `/config`.

**A turn dies on an unrecoverable error.** A goal set with the `/goal` command used to stay armed after such a failure. Version 2.1.234 made the goal clear itself and show a notice. Revoked auth, an exhausted credit balance and a context overflow are examples of these errors.

**Background tasks keep a goal waiting.** The same release ended indefinite waiting: when background tasks held up a `/goal` for 30+ minutes, Claude began checking in on them. The opt-out is `CLAUDE_CODE_GOAL_CHECKIN_MINUTES=0`.

**A build runs away.** Version 2.1.233 added memory cgroup support for Bash tool commands, so that a runaway build can't stall the session. This support is for Linux, it is opt-in, and it is controlled through `CLAUDE_CODE_TOOL_MEMORY_LIMIT`.

The four changes differ in what they ask of the user. Automatic continuation and goal check-ins arrived as new behavior with an off switch, goal clearing replaced the earlier stay-armed behavior, and the memory limit applies only after someone opts in.